**Resending a conversation that ends on an assistant message**

Sometimes a subagent in Anthropic's Python orchestration mode example (a nested agent loop on the Claude API) issues its next request with nothing new from the user side. The loop stores `response.content` under the `assistant` role and calls the API again straight away, with no tool results and no follow-up prompt attached. The extra request is not free with respect to the turn budget: it counts as one of the `MAX_SUBAGENT_TURNS` iterations. The condition that triggers this path is:

```python
if response.stop_reason == "pause_turn":
    continue
```